**Q: If I link billing in Linear, I can draw on our existing Anthropic commitment, but I'd still pay Linear's subscription on its own. Have I understood that?**

Yes on both points. Linked billing in Linear is a beta feature in which you link a Claude Platform organization that Anthropic bills directly, and Anthropic then bills you for the Claude usage in Linear. You can pay for that usage with an existing Anthropic commitment or pay as you go. Two limits apply. Some credits can't be used, so not every credit you hold will necessarily count toward this usage. Any subscription Linear charges is billed separately from the Claude usage that Anthropic bills.